**Q: When I create an MCP tunnel in the Claude Console, do I have to bring my own hostname? And can I leave the name blank?**

You don't bring a hostname, and you can't skip the name. For MCP tunnels on Claude Platform (research preview), clicking **New tunnel** opens the **Create tunnel** dialog box, where the name is a required field. It identifies the tunnel in three places: the tunnel list, the tunnel's detail page, and the MCP server picker used when configuring an agent. Choose something you will recognize in that picker.

The domain is assigned automatically and has the form `abcd1234.tunnel.anthropic.com`. After you click **Create tunnel**, the Console provisions the tunnel and opens its detail page, where the domain is shown.